Two of the three warehouse servers included with the finance plugin in Anthropic's knowledge-work-plugins repository are only placeholders: the MCP URL for Snowflake and for Databricks is not yet configured, according to the plugin's CONNECTORS.md. The third included server, BigQuery, is listed without that caveat. Teams that use Redshift or PostgreSQL will find those two products named as other options. All five fall under the data warehouse category, which plugin files refer to as `~~data warehouse`.